**The `.orphaned_at` marker in Claude Code's plugin cache**

`.orphaned_at` is a marker that Claude Code writes into a plugin's previous version directory when you update or uninstall the plugin. A background cleanup removes the directory once the marker is at least 14 days old, skipping any version it sees a session on the same machine still using. The sweep runs only while `installed_plugins.json`, the record of installs, lists at least one. After you uninstall your last plugin, orphaned directories stay until you install another.